`destructiveHint` and `idempotentHint` are two `ToolAnnotations` properties in version 2026-07-28 of the Model Context Protocol (MCP) specification that are meaningful only when `readOnlyHint == false`. The first concerns whether a tool's updates may be destructive, and the second whether repeated calls with the same arguments have no additional effect. For a tool with `readOnlyHint: true`, neither carries meaning, as in this example.

```json
"annotations": {
  "readOnlyHint": true,
  "destructiveHint": true,
  "idempotentHint": false
}
```